Devon, a backend engineer, runs a cleanup job that removes Claude chats through the API. Most calls succeed, but one comes back with a 503, and he worries that the chat is now half-deleted, with some pieces gone and others left behind.

The Claude API's Delete chat compliance endpoint, `DELETE /v1/compliance/apps/chats/{claude_chat_id}`, works in a fixed order. It deletes the chat's remote sessions before anything else. When that first deletion cannot be confirmed, the request returns a 503 carrying the error code `chat_delete_remote_sessions_unconfirmed`, and the chat itself is left unchanged.

If Devon's 503 carries that code, the chat still exists as it was, and his job should record it as not yet deleted. He can send the request again. When the call does go through, the chat and all associated messages and files are deleted permanently, with no way to reverse it.